Earlier content blocks can still sit in a request's message list and yet be left out by the Claude Messages API, which resumes from a summary instead. The API drops them automatically because they precede a particular marker. That marker, returned in a previous response with the summary inside it, is the `compaction` block produced by threshold compaction (beta).